Exa Deep Research is a plugin listed in the Claude marketplace, at claude.com/marketplace/plugins/exa. It brings Exa AI web search to Claude, along with content fetching, content extraction and multi-step deep research. The plugin delivers these capabilities in two forms: MCP (Model Context Protocol) tools and skills. Its marketplace summary reads: "Exa web search, content fetching, and multi-step research via MCP tools and skills."